Occasional network hiccups and "too many requests" responses worry the developer of a Ruby travel-itinerary generator, so he plans to wrap every call to Claude in his own try-again loop.

The Anthropic Ruby SDK already does this for certain errors from the Claude API. By default it retries up to two times, which makes three attempts in all. The failures that it retries are:

- connection errors
- timeouts
- 408 Request Timeout
- 409 Conflict
- 429 Too Many Requests
- 5xx server errors

A dropped connection or a 429 during itinerary generation therefore gets another attempt without extra code. A home-made loop around the call would add its attempts on top of the SDK's three. If he wants a different count, the `max_retries` option sets it; its default is 2.